**Question:** Subagent in Claude Code hits `maxTurns`. How do I tell it didn't actually finish?

**Answer:** As of Claude Code 2.1.246, the result says so. When a subagent stops because it reached its `maxTurns` limit, its output comes back marked as partial. The result also carries a hint to continue that subagent through `SendMessage`. Before 2.1.246, a subagent that ran out of turns appeared finished, so a cut-off result looked like a complete one. On 2.1.246 or later, look for the partial marking, and use `SendMessage` to continue the subagent's work.